**Preparing a Claude Code session automatically**

If Claude should begin its work already aware of your existing issues or of what recently changed in the codebase, or if environment variables need setting up first, Claude Code offers a lifecycle point for that preparation. A hook, meaning a handler you define that Claude Code triggers automatically, can be attached to the moment a session opens, whether it is brand new or resumed from earlier. That event is named `SessionStart`.